Less hand-written plumbing is the reason to let the SDK manage a message thread, the beta in which the Claude Messages API stores a conversation for a short time. Header handling, first-turn creation, removal of `system` and `tools` from later requests, and replay of the history are all done automatically. Persistence is not, because the history lives in process memory, and anything that has to last longer needs storage kept by the application. The tool is the SDK thread helper, `client.beta.messages.thread` in Python (2.2.0 or later) and TypeScript (1.2.0 or later), preferred to setting `thread` manually.